The Fusion MCP server, which lets Claude work in a live Autodesk Fusion session, has three requirements. First, Fusion must be installed and running locally. Second, the MCP server must be enabled in Fusion. Third, Claude Desktop must be installed and configured with the correct port.